To let Claude view and edit files through the Claude API, a request declares the Anthropic-defined text editor tool as `{"type": "text_editor_20250728", "name": "str_replace_based_edit_tool"}`. A developer who wants to limit how much text the tool's `view` command returns can add `max_characters`, which is optional. Java programs can build the declaration with a typed class from the `com.anthropic.models.messages` package called `ToolTextEditor20250728`, and that naming pattern carries over to the other statically typed SDKs.